**What the Claude API reports about each role**

For every role it lists, the Claude API gives an identifier (`id`), a name (`display_name`), an indication of whether the role is built-in or custom (`source`), and the times of creation and last update (`created_at` and `updated_at`). It also includes an object type marker, `type`, whose value never varies from `"rbac_role"`. Together these six fields make up a `BetaRBACRole`, the item type in the `data` array of the beta List RBAC Roles endpoint, which only Claude Enterprise organizations can call.